A missing email address on a transcript response is no sign of a deleted account. When the Claude Compliance API returns messages for a local session, one that ran on a Claude Enterprise user's machine, it skips email resolution entirely. The address comes from elsewhere: join `user.id` with the results of the local session list endpoint or of `GET /v1/compliance/apps/sessions/local/{session_id}`. On the messages endpoint itself, `session.user.email_address` is `null` in every response.